A retired schoolteacher named Walter wants to read what Reddit gardeners say about tomato blight, using Claude Desktop. The last time he tried to connect a program to a website, the instructions asked him for an API key, a credential that identifies a program to a service, and he gave up.

That obstacle does not arise with Reddit MCP Buddy, a plugin in the Claude marketplace on claude.com. According to its listing, the plugin needs no API keys and brings Reddit to Claude Desktop "with zero configuration required." The listing gives the reason in one line: it "Works instantly in anonymous mode."

Walter therefore has no key to obtain and no settings to fill in. He selects "Add to Claude" on the plugin's marketplace page and, by the listing's account, can start browsing in anonymous mode.